After verification for the Claude Team plan for scientists comes through, one step remains for a principal investigator whose lab already has a Claude Team plan: applying the discounted pricing to it. The plan has to be one that the investigator manages. To make the change, open Settings > Account and look under Program verifications, where the discount can be applied to the existing plan.